A volunteer on an open-source project, Ravi, tries to add a tool server for the whole repository, and Claude Code stops without adding it. A teammate wrote the project's `.mcp.json` by hand, and Ravi wonders whether that file is the cause.

It may be. Claude Code 2.1.327 changed this command:

```bash
claude mcp add --scope project
```

When `.mcp.json` lists its MCP servers at the top level with no `mcpServers` key, the command now stops instead of overwriting the file. The teammate's hand-written entries are left in place.

To check, Ravi opens `.mcp.json` and looks for an `mcpServers` key. Server entries at the top level with that key missing match the condition that makes the command stop.